**Posting the inbox recap to the whole team**

The manager of a bike repair shop wants the daily mail recap posted in Slack so that his mechanics can see it, instead of only in his own chat. He asks whether that changes how sign-in codes are treated. The Gmail inbox traps guide in Anthropic's Small Business plugin says its rule against reproducing authentication codes "hardens as the output travels."

A code in the chat is bad, the guide says, but a code in a Slack post or a saved document is worse. It outlives the conversation and reaches people who were never in it. Outward writes, such as that Slack post or a saved file, therefore get the strictest reading of the rule. A one-time password or reset email is counted and named only by category, with no subject, snippet, body or link.